Building a reminder calendar for a Claude Enterprise MCP tunnel starts with knowing where each date can be read. Dates that you set yourself belong to the server certificate and the certificate authority (CA) under the **Your own server certificate** option. A date held inside your install belongs to the server certificate under the setup token option or **Your own CA**. Everything else, meaning the CA under those two options and the connect token under all options, is shown on the tunnel's page in claude.ai.